**Going back to included usage only on a Claude plan**

A Claude Pro, Max, or Ultra subscriber who no longer wants to pay for work beyond the plan's limits can stop that billing whenever they choose. Afterward, the plan's included usage is all that is available, and requests no longer switch to standard API rates when a limit is hit. The way to do this is to open Settings > Usage and disable usage credits.